**What the `/plugin` screens in Claude Code show before installation**

The `/plugin` screens in Claude Code gained pre-install details over three releases. Version 2.1.143 (May 15, 2026) added projected context cost to the marketplace browse pane, given as per-turn and per-invocation token estimates. Version 2.1.144 (May 19, 2026) made the browse and discover panes show when a plugin was last updated. Version 2.1.145 (May 19, 2026) listed a plugin's commands, agents, skills, hooks and MCP/LSP servers on the Discover and Browse screens.